The registered Claude API audience in a Microsoft Entra tenant is shared: every identity in the tenant can request a token for it. In Workload Identity Federation, `audience` and `tid` alone therefore don't single out a workload. An Anthropic federation rule authorizes every managed identity and service principal in the tenant if it omits an `oid` (or `azp`/`appid`) match, or if its `subject_prefix` is a wildcard or a partial GUID.